**First run of our verifier, and some Activity Feed events have no leaf index. Is that tampering?**

Not on a first run. Access Transparency events served without an index at that point are your pre-log history. The transparency log (beta) appends the events recorded for your organization after the log was created. The index is served as `transparency_log_leaf_index`.

Two rules apply from then on. An event that had an index may never lose it. And while your organization is enrolled, no event may newly appear without one. Remember which events lacked an index on the first run, so that later runs can tell known history apart from an unindexed event that was not there before.